**Q: Suppose the code I'm scanning has a terminal escape sequence buried in it. Would the Claude Security plugin just copy that into the report?**

It is instructed not to. The report spec of the Claude Security plugin for Claude Code allows only two control characters in `CLAUDE-SECURITY-RESULTS.md`: newline (`\n`) and tab (`\t`). Every other control character is barred. The reason given is that the report is read in a terminal, where an escape sequence can rewrite what a human sees on screen. When such a byte genuinely appears in the scanned source code, the spec tells the report writer to describe the byte in words and not to reproduce it in the file.